Darius wants to hand Claude Code a rename across two hundred files and go get lunch, without returning to a stalled approval dialog. He is using Code Mode, an experimental, off-by-default feature in which Claude writes JavaScript that makes the tool calls and Claude Code runs it.

What decides the outcome is his permission mode. In Code Mode, the permission mode controls how the code that Claude writes is checked, and also whether he can talk to Claude while that code runs. Auto mode and `bypassPermissions` mode both let code run from start to finish without a permission prompt, so Darius starts his session in auto mode. He should still expect the occasional stop: some calls prompt even in those two modes, such as the actions that no mode auto-approves.